A team that wants to run agents on a server of its own, and to control them there with actions like pausing a misbehaving agent, needs to ask for access first. The people to contact are the organization's Anthropic account team, who take access requests for self-hosted Claude Managed Agents.